Comparing the defects and vulnerabilities stopped before merge with the ones that reached production gives the lagging indicator for Claude in the PR review loop, and the numbers come from the incident tracker and the PR history. Two other measures rely on data kept directly on Git: how long a pull request waits for its first review, expected to drop to minutes, and what proportion of review comments get resolved with no human touching the branch. Those two are the leading indicators.